Requests from a podcast-directory submission bot on `claude-opus-4-8` began failing after a refactor. The new serializer writes every field on every result, so calls with no side effects now carry `"state_changes": []`.

That empty array is the problem. In the browser use tool (`browser_toolset_20260801`), the `browser_state` block reports tab state, and its `state_changes` field lists a call's side effects. An empty array is rejected, so the field must be left out when there is nothing to report.

Two kinds of entry belong there: download events, and one `tab_opened` entry per tab that the call opened and that is still open when the call completes. A popup that closed before then gets no entry. Each opened tab's `tab_id` must also be present in `tabs`:

```json
{
  "type": "browser_state",
  "tabs": [
    { "tab_id": "tab-1", "title": "Submit", "url": "https://example.com/submit", "active": true },
    { "tab_id": "tab-2", "title": "Preview", "url": "https://example.com/preview" }
  ],
  "state_changes": [{ "type": "tab_opened", "tab_id": "tab-2" }]
}
```